Private markets are becoming a larger share of client portfolios, which leaves advisors needing simpler ways to handle the complexity, one partner argued in Anthropic's announcement of Claude for Financial Advisors. The company said its offering pairs a comprehensive marketplace with data and infrastructure for managing specialized investments, and that this data can be connected through Claude. The statement was made by iCapital.